To limit which sites a Claude Managed Agents agent can search or fetch, configure the agent toolset; moving to a self-hosted sandbox does not relocate that traffic. Bash, file operations and code run in your container under `self_hosted`, but web searches and page fetches are carried out on Anthropic's servers, just as in a `cloud` environment. The controls are `allowed_domains` / `blocked_domains` on the `web_search` and `web_fetch` tools, or disabling those tools altogether.